**Q: My tech lead wants the tradeoff for Claude's tool search in writing before approving it. What do we give up, and what do we get?**

You give up a little speed. With tool search on Claude Platform, definitions marked `defer_loading: true` stay out of the context window, and Claude spends one extra turn looking up a tool. That turn is a small amount of added latency.

In return you get a large reduction in baseline context usage, since the schemas aren't all loaded at the start.

Two conditions make the exchange sensible: the agent has many tools, meaning 10 or more, and most of them aren't needed on every turn. Note both in your write-up, because the saving comes from definitions that would otherwise sit in context unused.